"If nobody messages it, it won't do anything, right?" A developer at a ski resort asks this before reviving the snow-report agent, which usually runs each morning on a timer and also has a long job open.

On a self-hosted Claude Managed Agents server, two things can start work after an unpause with no message at all. Scheduled deployments begin creating sessions again. A workflow run that ends after the unpause, for example by reaching its time limit, can cause the agent to start a turn.

Both are handled before sending the unpause request:

1. Pause or archive every scheduled deployment of the agent that shouldn't run.
2. End the workflow runs of each session.
3. Wait until those runs have left the list of open runs.

Ending a run isn't enough by itself, so the developer doesn't skip the wait in step 3.